The payroll-prep skill in Anthropic's Small Business plugin measures overtime (OT) against each person's own pattern. A flag goes to the owner when someone's overtime is above 125% of their trailing 4-period average, or when a person who normally has no overtime logs any at all. A separate check compares hours with the schedule: total hours more than 10% above it are flagged. That second check applies only when a schedule exists.